A developer at a regional grocery chain wants Claude to report total sales by category from an inventory tool that returns long lists page by page. He considered writing a dedicated aggregation endpoint for every question managers might ask.

Programmatic tool calling on the Claude API offers another route. The model writes one script that makes all the tool calls from a code execution container. Between those calls the model isn't sampled, so it doesn't stop after each page to produce the next request. It reads only what the script prints: if the script fetches every page and prints the category totals, those totals are what the model reads, not the raw rows.

Starting the container and writing the script carry a fixed overhead, and each call still goes out to his code and back, so the approach suits jobs with many calls or large results.